`409` comes back from the Claude Tag API (beta, Claude Enterprise organizations only) when adding or updating a credential would create a prohibited overlap within a Bundle. The test depends on the other credential. If that one isn't read-only, the conflict is having exactly the same hosts and path prefixes, in any order. If it is read-only, meaning its `read_only` field is `true` and the API can't update or delete it, covering any host that it covers is enough, whatever the paths.